Script delivered through a navigation URL never reaches the human reviewer when approvals are triggered only by `javascript_exec` and `file_upload`. The approval callable of the beta browser toolset (Python and TypeScript SDKs for Claude) receives that call as an ordinary `navigate` and lets it pass. Order of checks matters here: the example URL policy, a check on the URL in each `navigate` call, turns down `javascript:` addresses earlier, so `confirm` is never invoked for them. The option is `url_policy` in Python and `urlPolicy` in TypeScript. The browser driver must refuse `javascript:` URLs.